**Laying out a request with many citable documents**

To let Claude cite from a whole set of articles in one Claude API call, one workable layout uses two consecutive user messages: the first carries the list of document blocks, and the second carries the question in a text block. The bot's role goes in the `system` parameter. In Python:

```python
messages = [
    {"role": "user", "content": documents},
    {
        "role": "user",
        "content": [{"type": "text", "text": f"Here is the user's question: {QUESTION}"}],
    },
]
```

This is how the Claude Cookbook's citations notebook (published March 14, 2024) calls `client.messages.create` for its PetWorld support bot, using `claude-sonnet-5-5`.